CSV and Excel are the two formats to which selected Jotform submissions can be exported from Claude, according to one plugin's marketplace listing. The same listing says that a user can review the responses a form received and compare the answers. These abilities are claimed for Form Creator, the plugin in the Claude marketplace that also creates Jotform forms and graded quizzes.